**Q: My MCP server returns a task from `tools/call` and Claude Code shows `Unsupported result type 'task' for tools/call`. Doesn't Claude Code support tasks?**

It does, but only when the request invites one. A task is a handle that an MCP server returns for long-running work instead of the finished output. Before answering with one, check that the request carries the MCP tasks extension. On a protocol revision 2026-07-28 connection, Claude Code puts its capabilities at `params._meta["io.modelcontextprotocol/clientCapabilities"]`, with `"io.modelcontextprotocol/tasks": {}` under `extensions`. A call that can't become a task omits that entry, and replying with a task anyway produces exactly this tool error.

If the extension was present, inspect your reply. Claude Code fails the call with the same message when the task answer has no `taskId` or no valid `status`.